A game studio has cancelled a prototype and wants its Anthropic workspace gone. The developer tries to do it all in one pull request, disabling the safeguard and removing the resource together, and the plan fails. Deleting the block outright fails as well, which surprises someone used to `lifecycle { prevent_destroy = true }`.

The Anthropic Terraform provider reads `deletion_protection` from Terraform state. This argument, on by default for `anthropic_workspace`, stops the provider from destroying or replacing a resource. Since the value in state is the one that counts, a single apply can't both turn protection off and destroy the resource. It is also why protection outlasts the deleted resource block, unlike `prevent_destroy`.

The studio needs two steps. First, keep the block, set `deletion_protection` to `false`, and apply. Then remove the block and apply again.